"not specified — skill uses defaults" is the note placed in a clinic's practice-area guide for any checklist item the supervising attorney chose to wave off. Claude is instructed to skip such items. The checklist is presented at the opening of the interview so that the supervisor can preview it and mark where they have firm opinions already. These instructions belong to `/legal-clinic:build-guide` in Anthropic's legal-clinic plugin.